**Putting a chart where the question was asked**

Questions about money often suit a chart, and a user can work with one most directly when it sits in the conversation itself. A developer looking for that pattern on Claude Managed Agents (beta) can find it in a personal finance assistant whose charts are interactive, appear inline, and are rendered by custom tools. The sample is the CopilotKit (AG-UI) quickstart in `anthropics/claude-quickstarts`.